# Worked Example: A Fulfillment Check With Claude and ShipBob

Suppose a ShipBob merchant wants a quick review of fulfillment operations and has added the ShipBob connector, which links Claude to the merchant's ShipBob account. The prompts below are illustrations built on the three uses that ShipBob names in its Claude marketplace listing.

**Before asking anything.** The connector relies on OAuth, a standard for authorizing an application's access to an account. It is ShipBob's claim that this keeps the data secure and scoped to the merchant's own account.

**First question: stock.** The merchant asks, "Which SKUs are about to stock out?" A SKU, or stock keeping unit, is the code for an individual item, and spotting the ones close to running out is the first use that ShipBob lists.

**Second question: problem orders.** Next comes, "Show me the orders in exception." Investigating such orders is another of ShipBob's listed uses.

**Third question: delivery.** The merchant finishes with, "Give me a transit breakdown of last week's shipments," which matches ShipBob's third example.

**What ShipBob says this replaces.** By the listing's account, answers about fulfillment operations arrive "in seconds, without opening a dashboard," and what comes back is "the data you'd otherwise build a report for." ShipBob also says that the connector goes beyond questions, letting merchants manage orders and inventory without switching tools.